Words drawn from a conversation or a presentation can reach Microsoft's icon service when Claude looks for an icon in PowerPoint. The add-in requests one noun ("chart", for example) but places no limit on the words Claude actually produces. Those words are relayed by `pivot.claude.ai`, Anthropic's server, and Microsoft receives them without the user's email address or account. This path belongs to the icon search feature of Claude for M365, which works with a Claude account sign-in and is absent from third-party platform deployments.